**We're comparing co-browsing tools and I'd love to know what an agent can actually mark up with in Zoom's. Do the scribbles stay on the page forever?**

It depends on which pen is used. The zoom-cobrowse-sdk skill in the partner-built Zoom plugin lists two for the Zoom Cobrowse SDK: an ordinary pen whose marks are persistent, and a vanishing pen whose marks disappear after 4 seconds. The other annotation tools are a rectangle, a color picker, an eraser and undo/redo. Both the agent and the customer can draw on the shared screen, through the settings `allowAgentAnnotation: true` and `allowCustomerAnnotation: true`.